A command that needs a secret for `api.github.com` can run in a self-hosted Claude Managed Agents sandbox without the sandbox ever storing that secret. A placeholder stands in for it, and the egress gateway (the proxy that carries sandbox traffic to the internet) substitutes the true value in requests bound for hosts named on the credential. With the gateway off, the server doesn't accept such a credential. The mechanism is called an environment variable credential.